A "Need admin approval" wall stops every user of Claude for Outlook at Claude's first attempt to read mail when one tenant approval is missing. Turning off `entra_sso`, the manifest's Entra single sign-on setting, does not remove the requirement, since the two consents are independent. Deployments that don't include the Outlook manifest have no need for it. The missing approval is the Microsoft Graph consent, whose URL comes from the `/claude-for-msft-365-install:consent` command.